**Joining late outputs into one `tool_result` block**

Joining applies to async tools on the Claude Messages API when one call has several outputs waiting. A `user` message may hold only one result for each call, so the outputs become a single block with the `status` of the newest and a line break between text pieces:

```json
{
  "type": "tool_result",
  "tool_use_id": "toolu_01",
  "content": "Job 12: still running. FAILED test_login\nJob 12: still running. FAILED test_logout",
  "status": "running"
}
```

The call's first running result, the one that made the call async, is excluded: never join a late output to it.